**Computer use tool: dropdowns and scrollbars**

The computer use tool on the Claude API lets Claude control a desktop with both mouse and keyboard. Mouse movements are not equally suited to every control: for supported models such as Claude Opus 5.5, certain UI elements, including dropdowns and scrollbars, might be tricky to manipulate that way. If you see this happen, try prompting the model to use keyboard shortcuts. In the `computer_toolset_20260801` toolset, keys and key combinations are pressed through the `key` member tool.